Someone branding a new product can be walked through vibe, typography and color palette decisions one by one, seeing the options as live HTML mockups like sample UI, color swatches and type specimens. They pick by clicking a card, or write their own answer if no card suits them. After that one prompt and its questions, Claude delivers a final plan and stops. This one-shot flow is the Claude Agent SDK's AskUserQuestion HTML previews demo, a TypeScript branding assistant.